Hitting a Claude limit in late December 2026 without being offered a reset doesn't mean that none is available. With usage credits turned on, Claude may not present the option when the limit is reached. An eligible user can go to **Settings > Usage** in the web, desktop or mobile app and apply it from there, up to December 24, 2026 at 11:59pm PT. The option waiting on that page is the single limit reset from the Holiday 2026 usage promotion.